**No 409 came back, so my overlapping Claude Tag credentials are safe, right?**

Accepted doesn't mean predictable. The Claude Tag API (beta, Claude Enterprise organizations only) returns `409` for only two kinds of overlap in a Bundle and accepts the others, which carry two risks.

First, when several credentials match one of Claude's requests, Claude Tag sends the one that comes first in the order of precedence. If they're at the same level, you have no way to choose which is sent.

Second, a request that matches both a credential and an allow entry can lose its credential in some channels. Don't add an allow entry for requests that a credential already covers.